Marisol sells hand-poured candles online and at weekend markets. Her web orders live in Shopify, her market sales go through Square, and her books are in Xero. She wanted to know whether Claude could connect to those tools, or whether she would have to switch to different software first.

Claude for Small Business, a plugin that runs in Claude Cowork, added 27 new integrations, meaning connections to outside tools. They cover tools that small business owners already use, including Shopify, Xero, Gusto, Square, Stripe, and Zapier. All three of Marisol's tools are among the named ones, so she can keep her current setup.

To connect them, she installs the plugin in Claude Cowork, runs `/smb-onboard`, connects Shopify, Square and Xero, and then picks a task.